An undocumented endpoint can be reached from a PHP application without giving up what the Anthropic PHP SDK client already handles. Authentication, retries and other client features continue to apply if the call goes through the client object. Supply the HTTP method, path, query, headers and body to the client's `request` method:

```php
$client = new Client();

$response = $client->request(
    method: 'post',
    path: '/undocumented/endpoint',
    query: ['dog' => 'woof'],
    headers: ['useful-header' => 'interesting-value'],
    body: ['hello' => 'world']
);
```